**Automatic plugin updates in local Code sessions (Claude Desktop on 3P)**

Automatic plugin updating is a Claude Code behavior in local Code sessions of Claude Desktop on third-party (3P), version 7.37095.0 or later. When the marketplace that a plugin comes from has auto-update on, Claude Code updates the plugin, and the user is neither asked nor told. Marketplaces listed in the `allowedPluginMarketplaces` key are an exception. Claude Code doesn't update them, so a pin that the administrator set on one of those marketplaces holds.